Music teacher Ilse gives lessons through her school's app, which has Zoom meetings embedded. One pupil appears as a black rectangle, another's picture never starts, and a third looks blurry. She passes all three reports to the app's developer.

Each symptom has its own entry in the Zoom Meeting SDK troubleshooting guide, a reference in the partner-built Zoom plugin in Anthropic's `knowledge-work-plugins` repository. The guide ties a black screen to denied permission and says to request camera permission. For video that does not start, it names a camera already in use and says to close other camera apps. Poor quality it links to low bandwidth, with the advice to check the network.

These are given as possible causes, so each is a first thing to try. The developer has the app ask for the camera, and Ilse asks the other two pupils to close camera apps and check their connection.